**Porting a Claude Haiku 5.5 streaming service from PHP to C#: same refusal behavior?**

*I assume the fallback middleware acts identically in every SDK language.*

For streamed Claude Haiku 5.5 refusals, it doesn't. Client-side fallback is beta SDK middleware that retries refused Messages API requests on your listed models, and it normally redeems fallback credit for you. Refusals on Claude Haiku 5.5 come with no credit token, and the SDKs split on how they handle that in a stream. PHP, Python, and Go retry only if the refusal arrives before any output. C#, TypeScript, Java, and Ruby never retry it in a stream. After the port, refusals that your PHP service retried before output will reach your C# code unretried, so check the stop reason on the final message.